**Restricting cloud or remote Claude Code use in an Enterprise role**

To stop a custom role from running Claude Code in the cloud or steering local sessions remotely, a Claude Enterprise admin opens the role's Capabilities tab and looks under Claude Code. The toggles there are Claude Code cloud sessions and Claude Code remote control. Any role that had Claude Code granted beforehand has both enabled, which keeps members' access as it was. Disabling cloud sessions also takes away remote control and the ability to start fixes in Claude Security.